Lena is changing an API in one Claude conversation and its web client in another, and she keeps flipping back and forth to compare them. In the Claude Desktop Code tab, each conversation is a session, and a second session can be opened beside the current one or in a separate window.

For a side-by-side layout, she holds **Option** on macOS or **Alt** on Windows while clicking a session in the sidebar. Right-clicking the session and choosing **Open in**, then **Split view**, does the same thing.

If she wants the session in a window of its own instead, the modifier key is **Cmd** on macOS or **Ctrl** on Windows, held while clicking the session. The menu route for that is a right-click, then **Open in**, then **New window**.